A county roads department is replacing its engineers' laptops next month, and several engineers have asked the IT lead, Marisol, how to carry their Claude Desktop data over to the new machines. Her agency uses Claude for Government, where the **Export and import between computers** setting lets members export their Claude Desktop data to a zip file and import it on another computer. It is off by default, so Marisol has to enable it in the admin portal:

1. Go to **Settings > Config > Product availability**.
2. Expand **Export and import between computers**.
3. Turn on its switch.
4. Click **Save changes**.

The setting needs Claude Desktop 6.6395.0 or later, and earlier versions ignore it. Marisol also tells the engineers that the exported zip file isn't encrypted.